The `/review-contract` skill, part of the Legal plugin in Anthropic's knowledge-work-plugins repository, gives four examples of YELLOW (Negotiate) deviations, meaning terms outside the organization's standard playbook position but still negotiable. The first is a liability cap at 6 months of fees when the standard is 12 months. The second is unilateral indemnification for IP infringement when the standard is mutual. The third is auto-renewal with 60-day notice when the standard is 90 days. The fourth is governing law in an acceptable but not preferred jurisdiction.